`sandbox.filesystem.allowWrite` is the Claude Code setting that opens extra write paths for commands in the Bash sandbox. When a tool only needs to write somewhere specific, this key keeps the tool sandboxed. Listing the tool in `sandbox.excludedCommands` is much broader, because an excluded command can run unsandboxed with the same access to files, credentials, and hosts that you have.

```json
{
  "sandbox": {
    "enabled": true,
    "filesystem": {
      "allowWrite": ["/tmp/build"]
    }
  }
}
```